The guided instrumentation workflow is one of the key capabilities of the Langfuse plugin for Claude Code, which connects Claude Code to the open-source LLM engineering platform Langfuse. The workflow assesses a project's current setup and adds three things: proper span hierarchy, token tracking and PII masking. It relates to the plugin's skill for setting up tracing and observability in LLM applications.